# Worked Example: Getting Ready for an Annual Meeting with Carta Investors

Suppose a fund manager is preparing for the firm's AGM, the annual general meeting with its LPs (limited partners, the fund's investors). The manager has added Carta Investors, a plugin from the Claude marketplace, and uses three of its skills.

**The firm's look.** The manager has the firm's website and a pitch deck from last year. The `carta-brand-extraction` skill can work from the website, from an existing deck or PDF, or from both. It captures four elements of the brand: colors, fonts, logo and imagery. It presents them as a brand board, and the manager can have that board in HTML, PDF, PPTX or React. The skill also saves the brand to Carta.

**The slides.** For the meeting itself, `carta-agm-deck-builder` produces a branded slide deck aimed at LPs. Its material is the manager's live fund data in Carta, including performance and the trend in NAV (net asset value), benchmarks, portfolio companies, capital deployed and LP geography.

**A likely question.** The manager expects someone to ask who else invested in one particular portfolio company. That question belongs to `carta-co-investors`, which is intended for co-investor analysis and for finding the investors in a specific portfolio company. It draws on Carta's SPA (stock purchase agreement) and cap table data, and it returns an interactive report in which the manager can click to drill down into the portfolio.